The Cognito Forms plugin, according to its listing in the Claude marketplace, covers both the creation of a form and the handling of what people submit through it. A user describes the form they need and, in the listing's words, can "build it instantly". After that, the user can query submissions, pull files and documents, and make entry changes as responses come in.